**What a rejected thread request costs, and where to read the cause**

No tokens are spent when the Claude Messages API refuses a request with one of its coded message thread errors, because the refusal comes before any model call. A message thread (beta) is the server-held conversation behind the `thread` parameter, and such a refusal leaves it and its expiry time exactly as they were. To find the cause, look past `error.type`, which is broad: `not_found_error` for status 404 and `invalid_request_error` for status 400. The specific value, such as `thread_not_found` or `thread_already_continued`, is in `error.details.error_code`.